**Java SDK: I set a different `toolChoice` on some Claude API turns. What breaks?**

The messages prompt cache is invalidated. In the `tools` → `system` → `messages` prefix hierarchy, a change to `tool_choice` hits the messages level, which is the last one. The Java and PHP SDKs call this option `toolChoice`, and the C# and Go SDKs call it `ToolChoice`.

Thinking blocks survive. On models with preserved thinking, editing tools, the system prompt or an earlier message invalidates later thinking blocks and can cause a 400 error, but changing `toolChoice` leaves them valid even though it costs you the cached messages. If the value has to vary mid-conversation, consider placing your `cache_control` breakpoints before the point where it varies.